**Gaining speed by changing what the model reads or writes**

Some ways of speeding up a Claude API application work by handing the model different material or getting different output from it. Cutting input tokens changes what it reads, cutting output tokens changes what it produces, and reworking the agent loop falls in the same group. What these changes put at risk is the content going into and coming out of the model, and that shared risk is why they are classed together under the name loop and output changes.